A biostatistician wants a forecast to compare his trial with earlier ones on the same efficacy measure, though registry records word their outcomes in many ways. Anthropic's Clinical Trial Forecast skill handles this through the `indication` field of project.json, the configuration Claude writes under the forecast_scope.md prompt. The field holds `name`, `aliases`, `reference_population` (the population the trial enrolls, in a line) and `key_endpoint`.

The `key_endpoint` has four parts:

- `label`
- `description`: the efficacy measure this trial and its precedents are judged on
- `keywords`: 5-10 words or phrases that find that endpoint in registry outcome text
- `typical_timepoint_weeks`: a number, or null

The keywords answer his concern, because they are what locate the endpoint in registry outcome text. The timepoint field may hold null instead of a number.